A middle school department chair is frustrated that labs end with filled-in tables that nobody examines. For grades 6–8, Anthropic's `k12-lesson-plan-creation` skill defines a 20–25 minute Investigation phase that is a quantitative investigation or data analysis. The SEP, meaning the science practice students carry out, is assigned explicitly. Mathematical reasoning is central, using graphs, rates, proportions and computational models as appropriate, because students should be analyzing, interpreting and making sense of data rather than just recording it. The plan names at least three look-fors with specific student behaviors and teacher moves. These cover both the SEP in use and the foregrounded crosscutting concept (CCC), such as energy and matter, systems, or cause and effect.